**Q: My MCP screenshot tool sends images back to Claude Code. Can Claude do anything with them in Bash, or does it only get to look at them?**

It can work with them as files. MCP servers give Claude Code extra tools, and some of those tools return images in their results. Claude Code 2.1.283 (September 25, 2026) improved MCP tool results so that an image returned by an MCP tool was also saved to a file. Because a copy existed on disk, Bash, Read and other tools could open it. To confirm that your installation includes this change, run `claude --version` and look for 2.1.283 or later.